**I assumed the Claude Code plugin for WebStorm was all-in-one. Do I really have to install the command-line tool as well?**

Yes, both pieces are needed. The Claude Code plugin for JetBrains IDEs, WebStorm included, ships without its own copy of the Claude Code CLI (command-line interface). What the plugin does is run the `claude` command inside the IDE's integrated terminal and then connect to it, so it has nothing to start when the CLI is absent.

The setup therefore has two steps:

1. Install the Claude Code CLI by following the Claude Code quickstart, unless you already have it.
2. Install the Claude Code plugin from the JetBrains Marketplace and restart the IDE.

Anyone who already uses `claude` in a terminal has finished the first step and only needs the plugin.